**Google Cloud project number**, a row under **Settings** > **Organization** in the Claude Console, confirms which Anthropic organization you're in on Claude Models on Google Cloud (Anthropic managed). It must show your project's number, not its ID. If the row is missing, you're probably in another organization, since Console links open wherever the browser is signed in. To open the right one, go to Claude Platform in the Google Cloud console (console.cloud.google.com/agent-platform/claude-platform), select your project, select **Anthropic managed** and click **Open Claude Console**.